**Budget checks and open work**

A session budget in Claude Managed Agents (beta) limits cost and has to be set in the request that creates the session. With async tools, where the agent calls tools from short scripts while it keeps working, the server checks the budget at two points: before each model request, and when a script makes a call. These checks don't guarantee a hard ceiling. Open work can continue at the cap, so the session's list cost can pass the budget.